**Server-side fallback: four refusals that stand**

Server-side fallback (beta) on the Claude API retries a refused request on another model, but four causes unrelated to rate limits end the chain. The refusal's category may be excluded. Default routing may have no model for that category. A tool-use block may still be open in a stream. A compaction summary may have been declined. In each case the response is the previous model's refusal, no later entry runs, and `stop_details.recommended_model` is `null`.